**URL format for a Monitor WebSocket watch**

Claude Code's Monitor tool can watch a server that pushes events over a WebSocket. To start such a watch, give Claude a URL with the `ws://` or `wss://` scheme. The URL has three restrictions: it must use ASCII characters only, it can't have embedded credentials, and it can't contain whitespace. Claude then connects directly instead of writing a polling script.